Grace runs a weekly lunch study group for the makers at her design studio. She wants to split an AI course into sessions and needs to know how the material is divided so she can assign one chunk per week.

AI Fluency for Builders, on Claude Academy, is organized into six modules, which gives her six sessions:

- Introduction and AI Fluency framework (2 lessons)
- How AI works (1 lesson)
- The 4D framework for builders (2 lessons)
- Discernment for builders (2 lessons)
- Tying it all together (1 lesson)
- Wrapping up (2 lessons)

The 4D Framework stands for Delegation, Description, Discernment and Diligence. The third module puts Delegation and Description to work, the fourth covers Discernment, and the fifth covers Diligence. Wrapping up brings all four together and includes the final quiz that earns the completion badge. The course takes about 3 hours.